The MCP connector is a Claude API feature that allows developers to connect to remote MCP servers directly from the Messages API. The servers it reaches are remote ones, and the connection is made from the Messages API itself. Anthropic launched the MCP connector in beta on May 22, 2025.